A team whose Agent Skills are called `processing-pdfs`, `spreadsheet-analysis` and `process-pdfs` has combined three styles: an -ing verb form, a noun phrase and an action-oriented name. Each style is acceptable alone, but the mixture should be avoided. Choosing one style for the whole library helps people mention a Skill in conversation or docs, tell what it does from its name, sort and search many Skills, and keep the set cohesive. The practice that delivers this is consistent naming within the Skill collection.